Amara runs a small design studio and handles its software subscriptions. A freelancer who uses Claude Code asks her about "extra usage", a phrase picked up from a community post, and neither of them is sure what to type or what to look up.

The phrase is an older one. In Claude Code, extra usage is now called usage credits, and the command that goes with it is:

```text
/usage-credits
```

The freelancer enters that command in a Claude Code session. Amara, who wants to read about the subject first, searches the Claude Code docs for "usage credits", since the current name is the one to use there. Any older article or thread that mentions extra usage is talking about what now carries the usage credits name.